To get entity and relation scores for the knowledge graph guide in Anthropic's claude-cookbooks repository, a user starts at the root of the repository. Dependencies come from `uv sync --all-extras`. The API key goes in a `.env` file, which is created from `.env.example` and then edited so that it contains `ANTHROPIC_API_KEY`. The last command launches the knowledge graph extraction evaluation, `eval_extraction.py`.

```bash
uv sync --all-extras
cp .env.example .env  # then edit .env to add ANTHROPIC_API_KEY
uv run python capabilities/knowledge_graph/evaluation/eval_extraction.py
```